# Specification: Lifecycle Badges for an Internal Claude Model Picker

Our model picker lists Claude API model names. Each entry gets a badge that copies one of Anthropic's four lifecycle terms, with hover text that keeps Anthropic's meaning.

| Badge | Hover text | Selectable |
| --- | --- | --- |
| Active | Fully supported and recommended for use. | Yes |
| Legacy | Receives no more updates and might be deprecated in the future. | Yes |
| Deprecated | Still works, no longer recommended, likely less reliable than an Active model. | With a warning |
| Retired | Unavailable. Requests fail. | No |

**Legacy and Deprecated stay separate.** Deprecation is the state in which Anthropic provides a recommended replacement and assigns a retirement date. For a Legacy model, deprecation is only a possibility.

**Warning text.** The Deprecated warning points to Active models, because Anthropic advises moving workloads there for the highest level of support and reliability.

**Retired entries.** These explain the symptom: on the Claude API, the Messages API answers with a 404 `not_found_error`.

**Date fields.** Anthropic's status table gives Active models "N/A" for deprecation and a tentative retirement date worded "Not sooner than". The picker must keep that wording, so the field is stored as text.

**Test fixtures.** The Fable and Mythos models exercise these rules, using the dates for Anthropic-operated platforms:

- `claude-fable-5` and `claude-mythos-5`: Active, not sooner than June 9, 2027.
- `claude-fable-5-1` and `claude-mythos-5-1`: Active, not sooner than September 1, 2027.
- `claude-fable-5-2` and `claude-mythos-5-2`: Active, not sooner than November 9, 2027.
- `claude-mythos-preview`: Deprecated, with a deprecation date of June 9, 2026 and the retirement field reading "To be announced".

The last fixture confirms that a Deprecated badge renders without a calendar date.